# Code review: a Python lookup for retired Claude model IDs

A pull request adds a plain Python dictionary that rewrites old model IDs before a service sends requests to the Claude API. It is meant to map each retired model, which no longer accepts requests, to Anthropic's recommended replacement.

```python
REPLACEMENTS = {
    "claude-opus-4-1-20250805": "claude-opus-4-8",
    "claude-opus-4-20250514": "claude-opus-4-8",
    "claude-sonnet-4-20250514": "claude-opus-4-8",
    "claude-3-5-sonnet-20241022": "claude-3-7-sonnet-20250219",
    "claude-3-haiku-20240307": "claude-haiku-4-5-20251001",
}
```

**Opus entries: correct.** Claude Opus 4.1 (deprecated June 5, 2026, retired August 5, 2026) and Claude Opus 4 (deprecated April 14, 2026, retired June 15, 2026) both have `claude-opus-4-8` as their recommendation.

**Claude Sonnet 4: does not match the recommendation.** It was deprecated and retired on the same dates as Claude Opus 4, but its recommended replacement is `claude-sonnet-5-5`.

**Claude Sonnet 3.5: broken target and a missing key.** The target, Claude Sonnet 3.7, is itself retired: deprecated October 28, 2025, retired February 19, 2026. It belongs among the keys, mapped to `claude-sonnet-5-5`. Claude Sonnet 3.5 also has two IDs, `claude-3-5-sonnet-20240620` and `claude-3-5-sonnet-20241022`. Both were deprecated on August 13, 2025 and retired on October 28, 2025, and both map to `claude-sonnet-5-5`.

**Claude Haiku 3: correct.** Anthropic deprecated it on February 19, 2026, retired it on April 20, 2026, and recommends `claude-haiku-4-5-20251001`.

The revised dictionary:

```python
REPLACEMENTS = {
    "claude-opus-4-1-20250805": "claude-opus-4-8",
    "claude-opus-4-20250514": "claude-opus-4-8",
    "claude-sonnet-4-20250514": "claude-sonnet-5-5",
    "claude-3-7-sonnet-20250219": "claude-sonnet-5-5",
    "claude-3-5-sonnet-20240620": "claude-sonnet-5-5",
    "claude-3-5-sonnet-20241022": "claude-sonnet-5-5",
    "claude-3-haiku-20240307": "claude-haiku-4-5-20251001",
}
```

The dates cited in this review hold for Anthropic-operated platforms such as the Claude API.